Someone you forgot to name as a tester will be turned away at the approval page when trying to link an organization to your Linked billing app, as long as the app isn't live. The page admits only the people on that app's **Test users** list. Should the person return to your app after the refusal, what your app gets is `access_denied`. Linked billing belongs to Claude Platform OAuth, which is in beta.